A customer uninstalled an agency's ticket assistant, and the agency's developer wonders whether the handler should keep throwing an error every time it fails to post to that customer's workspace.

It should not. According to the skill.md of the Linear × Claude Managed Agents bridge quickstart (anthropics/claude-quickstarts), a Managed Agents webhook endpoint returns 2xx once it has handled an event or decided to ignore it. Any other response triggers a retry, and about 20 consecutive failures auto-disables the endpoint.

For that reason the bridge logs and acknowledges Linear errors that a retry cannot fix, instead of throwing them. Those cases are a missing token for the org, a revoked install or a refused token refresh, and an agent session that Linear has closed.